**Worked example: a renewal record with gaps**

This example applies the saas-msa-review skill from the commercial-legal plugin in Anthropic's claude-for-legal repository to an imaginary agreement. Suppose ExampleCo's subscription agreement was signed on 1 January 2026, its initial term ends on 31 December 2026, it auto-renews annually, it requires 60 days' notice to cancel, and it renews at "then-current list price." Neither the contract nor the context gives an annual value, a business owner or a CLM identifier.

The register kept by the renewal-tracker skill expects twelve fields: `counterparty`, `agreement`, `signed_date`, `initial_term_end`, `renewal_mechanism`, `notice_period_days`, `cancel_by_effective`, `price_on_renewal`, `annual_value`, `business_owner`, `clm_id` and `status`. Nine can be filled in here:

```yaml
counterparty:         ExampleCo
agreement:            Subscription Agreement
signed_date:          2026-01-01
initial_term_end:     2026-12-31
renewal_mechanism:    "auto-renew annual"
notice_period_days:   60
cancel_by_effective:  2026-11-01
price_on_renewal:     "then-current list price"
status:               active
```

The date in `cancel_by_effective` is `initial_term_end` minus `notice_period_days`, written as an ISO date: 60 days before 2026-12-31 is 2026-11-01. The entry for `price_on_renewal` gives the mechanism as the contract writes it.

Three fields are absent on purpose. The skill directs Claude to omit anything it cannot determine from the contract or context and to note what is missing so that a human can supply it. The gaps here are `annual_value`, `business_owner` and `clm_id`, the three that the skill identifies as especially likely to need human input.

The review then closes with the next-steps decision tree defined under `## Outputs` in CLAUDE.md, tailored to what the review produced. Its default branches are draft the X, escalate, get more facts, watch and wait, and something else. The lawyer chooses among the options.